Rasa Vargas uses Claude Code every day and has signed up for Anthropic's Agent SDK workshop (the anthropics/agent-sdk-workshop repository). She hopes to skip writing Python and work through the exercises in the tool she already knows.

That route is not available for this workshop. The exercises are specifically about the Claude Agent SDK's Python API, so Claude Code cannot stand in for the SDK. They practice Python constructs: configuring a main agent with `ClaudeAgentOptions`, sending it prompts through `client.query()`, defining tools with the `@tool` decorator, and describing sub-agents (worker agents with their own isolated context) with `AgentDefinition`.

Rasa should therefore run the exercises with the Python SDK directly. Her time still pays off in Claude Code, because the two products share the same underlying primitives (tools, sub-agents and hooks) and the mental models carry over.